**Need a `BetaMessage` at the end of a Java stream?**

If the object you want from a streamed Claude API response is a `BetaMessage` and not a `Message`, the accumulation pattern in the Anthropic Java SDK stays familiar. A synchronous pipeline records events through `Stream.peek()`, and an asynchronous one records them inside `subscribe()`, just as with `MessageAccumulator`. The class to use for the beta object is `BetaMessageAccumulator`.